This body arrives with status 403 after an attempt to list chats through the Compliance API:

```json
{
  "error": {
    "type": "permission_error",
    "message": "Missing required scopes. Got: ['api:admin', 'read:compliance_activities'] Needed one of: ['read:compliance_user_data', 'read:org_audit']"
  }
}
```

The cause is the key type. The caller used a Console Admin API key, which can't hold the scopes for content or directory endpoints, so each of those endpoint families answers it with a 403 stating the required scope. Switching to a Compliance Access Key from claude.ai with `read:compliance_user_data` gives access to chats.